A lawyer comparing drafting tools asks a colleague whether this one looks only at the broad consumer privacy laws or also at rules written for particular industries.

It is built to look at both. The pia-generation skill in Anthropic's claude-for-legal privacy-legal plugin, which drafts Privacy Impact Assessments (PIAs), includes sectoral regimes in its legal basis checks and names HIPAA, GLBA, COPPA and FERPA as examples. For each such regime that applies, Claude is told to research any regime-specific basis or disclosure rules and cite primary sources.

Two further instructions go with that research. Claude is to verify currency, because, as the skill puts it, "statutory definitions and bases are amended often." It is also to flag uncertainty for attorney verification, so that an unclear point reaches the reviewing lawyer marked as unclear.